Anthropic's clinical-trial-protocol skill, kept in the anthropics/healthcare GitHub repository, includes safety vocabulary in its example abbreviation list for Section 10.14 of a protocol. AE expands to Adverse Event, SAE to Serious Adverse Event and SUSAR to Suspected Unexpected Serious Adverse Reaction. CTCAE is Common Terminology Criteria for Adverse Events, MedDRA is the Medical Dictionary for Regulatory Activities and SOC is System Organ Class. DSMB denotes Data Safety Monitoring Board, ULN denotes Upper Limit of Normal and WOCBP denotes Women of Childbearing Potential.